**I only read the main session stream. How should I label the two thread-message events in my UI?**

On that stream, which Claude Managed Agents (beta) calls the primary thread, the labels are simple. `agent.thread_message_sent` is the coordinator giving an agent a task or a follow-up, so "coordinator to agent" fits. `agent.thread_message_received` is something an agent sent up to the coordinator, so use "agent to coordinator", and remember it may be a question as well as a report.

Those labels are valid only on the primary stream of the multiagent session. Each event describes direction from the viewpoint of the thread whose stream carries it: "sent" means this thread sent the message, and "received" means it arrived on this thread. If you later open a subagent's stream, the labels need recomputing for that thread.